# Design note: returning a category tree with Claude structured outputs

**Goal.** Have Claude return nested product categories through structured outputs on the Claude API, which hold the output to a JSON Schema. Some rules differ on Claude 5.5 and earlier models.

**Rejected: a self-referencing node.** A recursive schema is one that refers back to itself. Recursion built with `$defs` or `definitions` returns a 400 error.

**Rejected: a root reference.** The API accepts `"$ref": "#"` outside `$defs` and `definitions`. Acceptance doesn't make it usable for this design, because recursive schemas aren't supported.

**Chosen: a flat array in which every item names its parent.**

```json
{
  "type": "object",
  "properties": {
    "nodes": { "type": "array", "items": { "$ref": "#/$defs/node" } }
  },
  "required": ["nodes"],
  "additionalProperties": false,
  "$defs": {
    "node": {
      "type": "object",
      "properties": {
        "name": { "type": "string" },
        "parent": { "type": ["string", "null"] }
      },
      "required": ["name", "parent"],
      "additionalProperties": false
    }
  }
}
```

A top-level category has a null `parent`, and the application rebuilds the tree from the names. The keywords `$ref`, `$defs` and `definitions` are supported, as are `required`, `default`, `pattern` and the seven basic types (object, array, string, integer, number, boolean, null). Here `node` never refers to itself. Both objects set `additionalProperties` to `false`, the only value that avoids a 400 error.

**Extending a node later.** Although `allOf` is supported, combining a `$ref` to `node` with a second schema would fail. An `allOf` of two or more schemas returns a 400 error when one member directly contains `$ref`, `anyOf` or `allOf`. It also fails when members conflict, for example over `type`. New fields should go straight into the `properties` of `node`.